# Upgrade checklist: habits to revisit after Claude Code 2.1.326 and 2.1.327

Claude Code 2.1.326 came out on November 16, 2026, and 2.1.327 followed on November 17. Go through this list after updating.

- [ ] **Check whether team sessions start in Code Mode.** Version 2.1.326 added support for turning on Code Mode while agent teams are enabled. If you had already turned Code Mode on, your sessions with teams on began starting in Code Mode.
- [ ] **Stop looking for numbers in `/mcp`.** The MCP server pages were reworked in 2.1.327. Actions lost their numbers everywhere except screen reader mode, so select them with the arrow keys and Enter. Local, remote and agent servers use the same layout, and the last item in each menu is Back.
- [ ] **Read the question before removing a marketplace.** In `/plugin`, the confirmation was reworded in 2.1.327 to say that removal deletes the settings and saved data of that marketplace's plugins.
- [ ] **Try transcript search on code again.** Since 2.1.327 it finds text in edits and in written files, so it can locate a string that Claude changed or wrote earlier in the session.
- [ ] **Decide on prompt suggestions in VS Code.** The VS Code extension gained a `claudeCode.promptSuggestions` setting in 2.1.326, and it turns prompt suggestions off.

The installed version is printed by `claude --version`.